**Setting `ANTHROPIC_WORK_SECRET` in a spawn script**

`ANTHROPIC_WORK_SECRET` holds the secret that Anthropic issues for a session in Claude Managed Agents (beta). A spawn script, which `ant beta:worker poll --on-work` calls to launch a self-hosted sandbox, fills the variable itself. The claimed work item comes in as JSON on standard input, and the script extracts its `secret` field and exports the result:

```bash
ANTHROPIC_WORK_SECRET="$(jq -r '.secret // empty')"
export ANTHROPIC_WORK_SECRET
```

These lines need `jq` on the poller host.